# Lab exercise: what the terminal shows and what the wire carries in a Claude stream

Run this program with the Anthropic Python SDK. It streams a reply from Claude Opus 5.6 through the Messages API and prints each piece of text on arrival.

```python
import anthropic

client = anthropic.Anthropic()

with client.messages.stream(
    model="claude-opus-5-6",
    messages=[{"role": "user", "content": "Hello"}],
    max_tokens=256,
) as stream:
    for text in stream.text_stream:
        print(text, end="", flush=True)
```

Only text reaches the terminal. The HTTP response underneath has more events, and three from a sample response are shown below.

```sse
event: message_start
data: {"type": "message_start", "message": {"id": "msg_1nZdL29xx5MUA1yADyHTEsnR8uuvGzszyY", "type": "message", "role": "assistant", "content": [], "model": "claude-opus-5-6", "stop_reason": null, "stop_sequence": null, "usage": {"input_tokens": 25, "output_tokens": 1}}}

event: ping
data: {"type": "ping"}

event: message_delta
data: {"type": "message_delta", "delta": {"stop_reason": "end_turn", "stop_sequence":null}, "usage": {"output_tokens": 15}}
```

**Observation 1.** The opening event already identifies the message by `id`, role and model, but its `content` array is empty and both `stop_reason` and `stop_sequence` are null. Code that needs the message ID can read it at the start.

**Observation 2.** The reason the response ended, `end_turn` in this sample, is delivered in `message_delta`, after the content blocks. Code that branches on the stop reason has to wait for it.

**Observation 3.** The `ping` has no content. The number of pings is not fixed, and they might be scattered throughout a response, so a second capture can differ from the first.

**Follow-up.** If you write your own reader for these events, give it a branch for types it has never seen. The versioning policy permits new event types, and code should deal with them gracefully.